**Tutorial: load a schema file in Python and get a dict back from Claude**

Some schemas are shared files that no Python class mirrors. Claude structured outputs, which make the response match a JSON schema supplied with the request, accept such a schema as plain JSON. This tutorial uses the Python `anthropic` package and claude-opus-5-6.

**Step 1: inspect the file.** Each object in `contact.json`, nested ones included, needs `"additionalProperties": false`. If you build or patch the schema as a Python dict, the value is spelled `False`.

**Step 2: handle unsupported constraints.** `transform_schema()` moves constraints that the Claude API doesn't support into the descriptions of the fields. It makes no request. You receive the transformed schema, which you may edit before use. That sets it apart from `client.messages.parse()`, which sends the schema. A Pydantic model is also a valid argument.

**Step 3: send and decode.**

```python
import json
import anthropic
from anthropic import transform_schema

with open("contact.json") as f:
    schema = transform_schema(json.load(f))

client = anthropic.Anthropic()
response = client.messages.create(
    model="claude-opus-5-6",
    max_tokens=1024,
    messages=[{
        "role": "user",
        "content": "Extract: John Smith (john@example.com) wants an Enterprise demo.",
    }],
    output_config={"format": {"type": "json_schema", "schema": schema}},
)
text = next(block.text for block in response.content if block.type == "text")
contact = json.loads(text)
```

The `next(...)` line selects the first block whose type is `text`, and `json.loads()` turns that string into Python values. If the file defines `name`, `email`, `plan_interest` and `demo_requested`, the result looks like `{'name': 'John Smith', 'email': 'john@example.com', 'plan_interest': 'Enterprise', 'demo_requested': True}`.